Searching a cron log for `REVIEW-CYCLE` finds nothing, even when the Claude Cookbook's scheduled repository reviewer is working. That wording belongs only to the notebook, where the first two review cycles are run by hand with the Python Claude Agent SDK. Scheduled cycles come from the companion script `scheduled_review.py`, and its status lines use a different prefix in the same position. The string to look for in a scheduled log is `REVIEW-RUN`.